A hiking-guide publisher asks its agent to verify a guidebook covering six trails, then types "thanks, that helps." The developer wants to know what the thorough setting should do with each message, given that the helper tool could accept far more than six jobs.

Claude Platform's orchestration mode example, written in Python for `claude-opus-5-6`, answers in its `MODE_ENTER` reminder. While the mode is on, the model is told to use the Workflow tool, which runs subtasks as parallel agents, "on every substantive task, sized to the problem's natural decomposition rather than the maximum the tool allows." It is told to work solo "only on conversational or trivial turns."

Under those instructions the guidebook check calls for a workflow shaped by the material, perhaps one subtask per trail, even though the example's cap is 200. The thank-you is conversational and needs no helpers. The reminder is a mid-conversation system message, which requires a supporting model and platform.